Every end customer that a platform serves with Enterprise Frontier Safeguards (EFS, in beta) on Claude Models on Google Cloud (Google managed) has their own user profile, marked as eligible. For a new end customer, one request handles creation and marking together. The eligibility list's `elst_` ID goes in the `efs_edc_20261119` entry of `policy_attestations`, the default workspace's ID goes in `workspace_id`, and `betas` carries `platform-efs-attestation-2026-11-05`. The Python SDK method is `client.beta.user_profiles.create`:

```python
workspace_id = "wrkspc_01JwQvzr7rXLA5AGx3HKfFUJ"

client = anthropic.Anthropic()

profile = client.beta.user_profiles.create(
    name="Example Co",
    policy_attestations={
        "efs_edc_20261119": {
            "type": "list",
            "eligibility_list_id": "elst_011CZkZEw1jJdr7oATSiWoB2",
        },
    },
    workspace_id=workspace_id,
    betas=["platform-efs-attestation-2026-11-05"],
)

print(profile.id)
```